Six architecture layers each get their own node fill color in a light-themed code map: Client/UI, Server/API, SDK/Core, Agent/Logic, Data and External. A code map is an interactive HTML diagram of a codebase whose components are drawn as rounded-rectangle nodes grouped by layer. The table that pairs each layer with a fill is headed "Layer color palette (light theme)" and appears in `code-map.md`, the code-map template of the playground skill in Anthropic's Playground plugin (repository anthropics/claude-plugins-official).